**Time units on routings and actuals in data-consolidate**

For routings (a part's operations with setup and run standards) and actuals (hours booked against an operation), the `data-consolidate` skill in Claude for Manufacturing records each time in its original unit, minutes or hours, with the unit named. The unit is read from the header or a unit column, never from the size of the number. If a unit is undeclared, or a routing states minutes while the actuals for the same operation state hours, both rows are flagged and no conversion enters the dataset. The backflush check may convert for its own comparison, and it prints that it did.